**Writing model, tool and orchestration settings for an agent in Terraform**

Several options of a Claude Managed Agents agent are written in Terraform as a key with an empty object. High effort is `effort = { high = {} }`, the agent toolset is `tools = [{ agent_toolset_20260401 = {} }]`, and enabled workflows are `multiagent = { multiagent_20261001 = { workflows = { enabled = {} } } }`. The model itself is `model = { id = "claude-opus-5-5", effort = { high = {} }, speed = "standard" }`. All of these forms come from the example that Anthropic's Terraform provider documentation gives for `anthropic_beta_agent`.